**Q: My team builds a plugin for Claude, and I assume the point of accepting Claude accounts at login is mostly to win first-time users. Is that how Anthropic pitches it?**

Yes, acquiring new users is the first of two benefits Anthropic lists for developers who adopt Sign in with Claude, the beta feature from December 16, 2026 that lets people sign up for supported plugins with a Claude account. Anthropic's claim is that it reduces drop-offs at sign-up by making it easier for Claude users to try a product for the first time. The second listed benefit concerns people who are already customers: they can link their existing plugin account with their Claude account.